**Describing two repositories to an MCP server**

To point a Model Context Protocol (MCP) server at both a frontend and a backend repository, a client can list two entries, each identified uniquely by a `uri` and optionally labeled for display with a `name`:

```json
[
  {
    "uri": "file:///home/user/repos/frontend",
    "name": "Frontend Repository"
  },
  {
    "uri": "file:///home/user/repos/backend",
    "name": "Backend Repository"
  }
]
```

Only the `file://` scheme is allowed for the identifier in the `2026-07-28` specification, as a MUST requirement. Each entry is a root definition from the Roots feature, deprecated as of that version.